An app receiving live Zoom media through the RTMS SDK must supply a client ID and a client secret, and may also choose the port and path of its webhook server. All four are set through the environment, according to the quickstart in the partner-built Zoom plugin (anthropics/knowledge-work-plugins). Port 8080 is the value shown for the optional `ZM_RTMS_PORT`, and `/webhook` for the optional `ZM_RTMS_PATH`. The mandatory credentials go in `ZM_RTMS_CLIENT` and `ZM_RTMS_SECRET`.

```bash
# .env
ZM_RTMS_CLIENT=your_client_id
ZM_RTMS_SECRET=your_client_secret
ZM_RTMS_PORT=8080
ZM_RTMS_PATH=/webhook
```